**Q: We're pinned to Claude 4-series models for now. Do we have to upgrade to a 5.x model before Claude can call several tools in one turn?**

An upgrade isn't required if you run one of the six 4.x models that support parallel tool use, the feature that lets one response carry multiple `tool_use` blocks (tool requests):

- Opus: `claude-opus-4-8`, `claude-opus-4-7`, `claude-opus-4-6`, `claude-opus-4-5-20251101`
- Sonnet: `claude-sonnet-4-6`
- Haiku: `claude-haiku-4-5-20251001`

Two of these IDs carry a date suffix, the Opus 4.5 one and the Haiku 4.5 one, so compare your pinned strings character by character. On these models, your Claude API code should be ready for several calls per response and return every `tool_result` in a single user message.